**The two levels of `BetaToolRunnerParams`**

`anthropic.BetaToolRunnerParams` is the second argument of `client.Beta.Messages.NewToolRunner` in the Anthropic Go SDK; the first is a `[]anthropic.BetaTool`. It has two levels. `Model`, `MaxTokens` and `Messages` are request fields and belong inside `BetaMessageNewParams`. `MaxIterations` belongs directly on the outer struct. The tool runner is in beta. Here `weatherTool` is a tool made earlier with `toolrunner.NewBetaToolFromJSONSchema`.

```go
runner := client.Beta.Messages.NewToolRunner(
    []anthropic.BetaTool{weatherTool},
    anthropic.BetaToolRunnerParams{
        BetaMessageNewParams: anthropic.BetaMessageNewParams{
            Model:     "claude-opus-5-6",
            MaxTokens: 16000,
            Messages: []anthropic.BetaMessageParam{
                anthropic.NewBetaUserMessage(anthropic.NewBetaTextBlock("What's the weather in Paris?")),
            },
        },
        MaxIterations: 5,
    },
)
```